Players of a board-game companion app type rules questions into a text box. To keep Claude on topic, the developer wrote a long system prompt that lists the supported games and tells Claude to decline anything else. She assumed this made the feature tightly limited.

For Claude Platform's classification of offerings as promptable (open-ended instructions and output) or non-promptable (instructions, output, or both reliably limited), that assumption fails. When end customers, meaning your own customers, can type their own requests, the instructions count as open-ended even if the product adds a system prompt. A system prompt alone isn't enough to earn the non-promptable classification; the product needs guardrails that enforce the limit. The distinction matters if she offers end customers Enterprise Frontier Safeguards (EFS) or, on certain models, zero data retention (ZDR).